An amount of "500" in a Claude Managed Agents session budget means five dollars, not five hundred, because budget amounts are in cents. That matters to any code that displays the cap while a session runs. Such code can get the cap from the usage snapshot itself: for a session that has a budget set, the `session.usage` event echoes it back as `budget`. The echo depends on the session having a budget, so a handler should allow for sessions created without one.